**Why does the regulatory-legal plugin make such a fuss about closing a gap? It's only a status field.**

The gap-surfacer skill in Anthropic's regulatory-legal plugin treats closing a gap as resolved, and certifying compliance, as acts with legal consequences. Its message to non-lawyer users gives two reasons. The first concerns the certification itself, which "can be used against the company if it's later shown to be wrong." The second concerns timing: "premature closure leaves exposure unaddressed." A gap, in this plugin, is a tracked shortfall between a regulation's requirement and your policies, and marking it closed too early leaves the underlying exposure in place. For those reasons the skill has Claude ask a non-lawyer whether an attorney has reviewed the matter before the gap is closed or a certification is produced.